A game studio keeps several Claude Managed Agents for playtest triage and wants a chat message in the team channel whenever one of them is added, revised or retired. During testing, an engineer sends an update to an agent and no message appears.

Four webhook `data.type` values describe an agent's life: `agent.created`, `agent.updated`, `agent.archived` and `agent.deleted`. The silence has a likely explanation in `agent.updated`, which fires only when a new agent version is published. Updates that create no new version do not fire it.

The channel message for `agent.updated` should therefore read as "new version published", not as a record of every update call. Subscribe the endpoint to all four types in Console under Manage -> Webhooks. Fetch the agent for details on the first three; `agent.deleted` leaves no object to fetch and is final.